Before letting her team install anything new, Priya, the pipeline lead at a small animation studio, always asks who made it. An artist has requested a way for Claude to work inside Blender scenes, and Priya wants to know whether it comes from an unknown hobbyist or from somewhere she recognizes.

The tool in question is the Blender connector for Claude, and it was built by the Blender developers themselves. It was released as part of Claude for Creative Work. The connector gives Claude access to the open Blender scene through Blender's Python API. To try it, the artist adds the Blender connector in Claude Desktop and installs its add-on from the Blender MCP Server page. It requires Claude Desktop on the machine that runs Blender and is not available through claude.ai in a browser.